**What `input_schema` do I write for the Claude API's code execution tool?**

You don't write one. User-defined tools need a name, a description and a JSON Schema for their inputs, but the code execution tool, which lets Claude run code in a sandboxed container on Anthropic's infrastructure, requires no schema. Declare it as an entry in the request's `tools` array with two fields:

```json
{
  "type": "code_execution_20260120",
  "name": "code_execution"
}
```

The `type` is the dated identifier `code_execution_20260120`, and the `name` is plain `code_execution`. That declaration is the entire tool definition.